Each greenhouse in a plant nursery has a different monitor, and the developer of an irrigation-scheduling agent keeps a hand-written table of shrink ratios. One Python calculation replaces the table when Claude's computer use tool runs on a model earlier than Claude Opus 4.7, where screenshots are limited to 1,568 pixels on the long edge and about 1.15 megapixels.

```python
import math

width, height = 1680, 1050
scale = min(1.0, 1568 / max(width, height), math.sqrt(1_150_000 / (width * height)))
screenshot = capture_and_resize(int(width * scale), int(height * scale))


def execute_click(x, y):
    perform_click(x / scale, y / scale)
```

`capture_and_resize` and `perform_click` are the application's own functions. The `1.0` leaves small screens unscaled. Here the factor is about 0.807 and the image becomes 1356x847. Dividing by `scale` returns Claude's coordinates to the real screen. Claude Opus 4.7 and later models have higher limits and should be sized by visual tokens instead.